**Our team runs OpenShift in our own data center. I thought Claude's Workload Identity Federation only worked with cloud providers like AWS. Are we out of luck?**

You're covered. Workload Identity Federation (WIF) for the Claude API works with self-managed Kubernetes clusters, including kubeadm, k3s, OpenShift and on-premise distributions. No cloud identity provider is needed, because the cluster already issues identities of its own. It signs an OIDC JSON Web Token (JWT) for every pod through projected service account tokens, and the cluster's API server acts as the OIDC issuer for those tokens. Your pod uses its projected token as the identity token it exchanges for access to the Claude API. The exception is a cluster that runs SPIRE, where the SPIRE OIDC Discovery Provider is the issuer.